On Samira's workstation, a monitoring program has to stay on one particular port all day. It is the same port that she fixed for signing in to a remote MCP server from Claude Code, so each attempt ends in `OAuth callback port <port> is already in use`. She has been shutting the monitor down before every login.

Moving the callback removes the conflict. Claude Code starts a local listener to receive the OAuth sign-in callback, and that listener can use another port. When a program needs the original port permanently, Samira registers a different redirect URI with the MCP server. She then sets that URI's port in Claude Code with the `MCP_OAUTH_CALLBACK_PORT` variable or with `--callback-port`, whichever she already uses. After that she starts the sign-in again, for example by selecting the server in `/mcp`.